A link back to its source accompanies each answer or output, so a reader can follow a result to the material behind it. Anthropic's changelog describes this linking as a property of the interactive legal tools it calls artifacts, which take forms such as dashboards and trackers. These tools make up the artifact gallery in Claude for Legal.